The head of a small litigation team finishes configuring a new legal plugin and stares at the prompt with no idea what to try or what the thing can even do.

The cold-start-interview skill of the litigation-legal plugin (GitHub repository anthropics/claude-for-legal) anticipates this. Once the practice profile is written, Claude offers, "Want to see what I can help with?" If the user says yes, it shows a specific list of what the plugin does best, each item with a command to try: matter intake, inbound demand triage, demand letters, deposition outlines, legal holds and a portfolio rollup.

One offer addresses two problems the skill names: the cold-start problem (not knowing what to do first) and the value-prop problem (not knowing what the plugin can do). Claude skips the step if the user already named a concrete first task during the interview.